An on-call engineer at a logistics firm is paged because an internal Model Context Protocol (MCP) client started failing after another team updated a tool. The same call is rejected each time, with an error saying that headers are missing or disagree with the body.

The client may be holding an outdated tool definition. SEP-2243 (created 2026-02-04, Final) describes the recovery for the Streamable HTTP transport, where parameters marked `x-mcp-header` in a tool's `inputSchema` are mirrored into `Mcp-Param-*` headers. When a server rejects a request because required `Mcp-Param-*` headers are missing or do not match the body, the client SHOULD:

1. call `tools/list` to obtain the current `inputSchema`;
2. retry the original request with the appropriate headers.

The SEP gives such rejections HTTP `400 Bad Request` and JSON-RPC error `-32001` (`HeaderMismatch`). As a historical record it omits later changes, which the current MCP specification covers.